**Q: My always-on agent needs the user's access tokens. My understanding is that the agent shouldn't attach them to requests itself. Do I have that right?**

You do. Anthropic's guide "Building always-on agents" acknowledges that these agents often need sensitive user credentials, like passwords or access tokens, to be useful. The pattern it recommends for the credential store is a proxy that sits outside the agent's environment and adds credentials to outgoing requests. The agent sends its requests without credentials, and the proxy injects the real ones before forwarding them. This is one of three permission components in the guide, alongside auto mode and deferred tool calls.